**Questions and answers on Joel Hron's view of Cowork**

Joel Hron is CTO of Thomson Reuters, which was piloting Cowork, Anthropic's agentic product for non-technical knowledge work, when he spoke with Anthropic.

**What surprised him?**
Cowork's strength with everyday enterprise files did, spreadsheets and presentations in particular. He found it extremely impressive at analyzing, transforming and generating outputs in those formats. He recalled people who were skeptical at first and came back a couple of hours later saying, "I'm converted." Such credibility, he said, "is earned through real workflows, not demos."

**Which work does he think it makes feasible?**
He pointed to work at a scale that used to be hard to justify. Teams that produce survey-based insights can tailor analyses and client-ready materials to different audiences far more efficiently, because Cowork helps parallelize what had been manual effort.

**How does he relate it to Claude Code?**
Thomson Reuters was beginning to see these shifts in its engineering processes with Claude Code, and Hron said Cowork has the potential to bring similar change to other aspects of the business.

**Where is the biggest untapped potential?**
Hron located it in the move from person-by-person learning to reusable internal capabilities. That would mean shared plugins, standard workflows for common tasks and a way to spread "how we work" patterns enterprise-wide. Engineering norms like code review were his model, with lightweight mechanisms so that the best approaches spread quickly and safely.

**What would he tell another large enterprise?**
His advice had four parts: begin with a focused group of capable early adopters who pressure-test real workflows, choose meaningful use cases since trust builds on consequential tasks, treat governance as an enabler, and measure value beyond time savings.